A support-tools developer at a travel company catches every failure of her role lookup and shows staff the same message: "Request failed, status 400." Nobody can tell from it what went wrong.

The Claude API's List RBAC Roles endpoint (`GET /v1/organizations/rbac_roles`, Claude Enterprise organizations only) gives a more precise signal. Its endpoint-specific codes appear as the value of `error.details.error_code` in the response body. Two of them share HTTP status 400: `organization_type_not_supported`, when the endpoint does not support the organization's type, and `parent_organization_required`, when the calling organization belongs to no parent organization although the endpoint serves only organizations that do.

She reads `error.details.error_code` and writes a message for each. She keeps a fallback branch too, because the endpoint can also return the general HTTP errors.